**The `sk-ant-oat01-` prefix in server logs**

`sk-ant-oat01-...` is the form of an environment key in self-hosted Claude Managed Agents, and it's the string to search your logs for. Such a key might have been written to the server log if someone gave it to the `cma-server-admin` command where an ID belonged. Replace each environment key that the search finds. You can do this ahead of an upgrade, and it's necessary because a secret exposed by an earlier release remains valid until it's replaced.